**Is there still time to order?**

The date an item runs out matters less than whether a new order can arrive first. If the supplier's lead time is longer than the days that stock will last, a stockout is already coming, and the item is labeled "past the point of no return." Cover that falls inside lead time plus a safety buffer earns "order now." A comfortable item due on the next cycle is "order soon," and one needing nothing is "fine." This four-way sorting is how the inventory-planner skill in Anthropic's Small Business plugin ranks urgency.